`claude mcp add --web`, the Claude Code command that adds a remote MCP (Model Context Protocol) server to claude.ai as a connector, validates both of its arguments. The name has to be 1 to 128 characters, or it prints `The name must be 1 to 128 characters`. The address has to use `https://`, or it prints `--web needs an https:// address`; a server on `http://` is added with `--transport http` instead. The host name has to be ASCII, and the message `--web needs the host name in ASCII` shows which host name to use.